A financial advisor preparing for a client review can get a prep document that begins with an Executive Summary and a Data Note, then moves through numbered headings starting with Client Snapshot, Relationship Signals, Since We Last Met and Portfolio Review. Its title follows the pattern "[Client Household Name] — [Timeframe] Review Prep". That layout is defined in `skills/pre-meeting/templates/pre-meeting-template.md`, the template filled in by the `/pre-meeting` skill of Anthropic's Claude for Financial Advisors plugin (GitHub repository anthropics/claude-for-financial-advisors).